`SandboxNetworkConfig`, the sandbox network configuration type in the Claude Agent SDK for Python, gained four fields in version 0.1.71: `allowedDomains`, `deniedDomains`, `allowManagedDomainsOnly` and `allowMachLookup`. The additions brought it to parity with the TypeScript schema and let Python SDK users configure network allowlists with proper type hints.